Processing a data file, running a financial model or producing a visualization can call for more than an agent offers natively. A Claude Agent SDK agent can cover such work by executing Python scripts itself, which brings in procedural knowledge, heavy computation, data analysis and further integrations. In the Claude Cookbook's chief of staff tutorial, dated September 12, 2025, the feature used for this is the Bash tool, and running scripts is only one of the things it does.